A furniture retailer's support bot receives a photo of a broken hinge along with a question, and the backend has already looked up two help articles that match. The developer assumes the articles need their own message, separate from the photo, and starts splitting one customer turn into several.

That split is unnecessary in the Claude Messages API. Each article can go in as a `search_result` content block, a block that holds your own text with a `source` and `title` so Claude can cite it. Inside a user message, `search_result` blocks may share the `content` array with any other kind of content block. The two articles, the customer's `text` question, an image block for the photo and even a document block for the assembly manual can all travel together in a single user turn.